**Removing a service account from a workspace on the command line**

To drop a service account's workspace membership from a terminal, set `WORKSPACE_ID` and `SERVICE_ACCOUNT_ID` to the two IDs, and put an `org:admin`-scoped OAuth access token, never an Admin API key, in `ANTHROPIC_API_KEY`. Then send a DELETE request:

```bash
curl https://api.anthropic.com/v1/organizations/workspaces/$WORKSPACE_ID/service_accounts/$SERVICE_ACCOUNT_ID \
    -X DELETE \
    -H 'anthropic-version: 2026-10-21' \
    -H "Authorization: Bearer $ANTHROPIC_API_KEY"
```

This command invokes the Claude API endpoint named Delete Service Account Workspace Member.